An MCP server may be reached and still refuse an OAuth credential held in a Managed Agents vault, or the credential may have no stored access token to present. In either case, where any attempted refresh failed to recover the credential, the end user usually has to authorize again. The Claude API signals this outcome with `status: "invalid"` in the response from the beta endpoint `POST /v1/vaults/{vault_id}/credentials/{credential_id}/mcp_oauth_validate`.